**Server-managed settings and Console API keys in Claude Code**

Server-managed settings are an organization-level control for Claude Code that can be configured in a claude.ai Team or Enterprise organization. Their reach has a limit: they don't apply to a Claude Code session that authenticates with an Anthropic Console API key. An organization whose developers run sessions on Console API keys can't count on the settings from its claude.ai organization arriving in those sessions.